**What is Adspirer Search Ads? I saw the name in the Claude marketplace.**

Adspirer Search Ads is a plugin listed on the Claude marketplace at claude.com. It acts as a PPC (pay-per-click) and paid search agent for two ad platforms: Google Ads and Microsoft Advertising, which is also called Bing Ads. Its listing gives it four jobs. It researches competitors' ads, it plans search advertising campaigns, it launches them, and it then runs them autonomously. The listing has an "Add to Claude" link for adding the plugin.